Pulling in the Anthropic C# SDK from inside the code file, with a `#:package Anthropic@*` directive, does not work when an existing `.csproj` compiles that file. The same is true of a `#!/usr/bin/env dotnet` shebang at the top of `Program.cs`. Both lines belong to .NET file-based-app syntax, and a project build rejects them with `CS1024: Preprocessor directive expected`. A Claude API project gets its SDK reference from the command line instead:

```bash
dotnet add package Anthropic
```